Late on a Friday, the only Owner of a meal-kit delivery company is unreachable, and a reviewer finds the security review screen blank. A notice tells him to ask an organization owner, so he assumes he must wait until Monday.

He has more options. The claude.ai Security posture page has been turned off, which is why it shows **Security Center is off** and no results. His only access comes from the **Security posture** row of his custom role, so he gets the notice and no **Turn on** button.

The notice names fewer people than the rule allows. A Primary owner can turn the page on, and so can any member whose custom role has **Owner access**. Those members, like an Owner, see a **Turn on** button when they open the page while it is off. The reviewer can ask any of them.